**Two Azure subscriptions, one model, same cutoff?**

*On Microsoft Foundry, our production subscription sends traffic to Claude Opus 4.5 every day. A second subscription has never called it. Do they lose access together?*

Not necessarily. Anthropic's deprecation notice of November 23, 2026 set two Foundry dates for Claude Opus 4.5, and a subscription's request history decides which one applies:

- February 22, 2027, for Azure subscriptions that sent requests to the model before January 22, 2027.
- January 22, 2027, for every other Azure subscription.

Your production subscription meets the condition for the February date. The second one gets the January date if it sends no request to Claude Opus 4.5 before January 22, 2027. Once the model is retired for a subscription, requests to it fail.